**Development-environment testing in a Claude Sonnet 5.6 migration**

Development-environment testing is the final item on the checklist for moving Messages API code to Claude Sonnet 5.6, and it appears there for every starting model. The step is to run the migrated code in a development environment before switching any production traffic. Earlier items on the same checklist prepare for it: test several effort levels, set one, measure the cost, and review the prompts the application sends.